Tokens read from the prompt cache, tokens written to it, and the system prompt all add to the number that decides when a Messages API conversation is summarized. Anthropic observed this on Claude Haiku 5.5 with the 5-minute cache: caching a part of the prompt did not remove it from the count. The first request whose full prompt reached the configured limit was the one that got summarized. That limit is the trigger for compaction at a token threshold.